# Checklist: creating and probing an OpenShell sandbox by hand

In the `openshell/` demo of anthropics/claude-quickstarts, the script `on-work.sh` prepares an NVIDIA OpenShell sandbox for each Managed Agents session. Someone who customizes the demo or builds a sandbox manually has to respect the same constraints.

- [ ] **The image runs as a non-root user.** OpenShell will not run a workload as root. With `USER root` in the image, `sandbox create` stops with `IdentityResolutionFailed: descriptor error: workload identity must not contain UID or GID zero`. Keep the Dockerfile's `USER sandbox`, or choose another non-root user that already owns `/workspace`, since OpenShell never changes that directory's ownership.
- [ ] **The name fits in 19 characters of `[a-z0-9-]`.** The script spends four on `shs-` and 15 on the end of the session ID, with the complete ID kept in the `session` label. A six-character prefix would leave room for 13 characters of the ID. Going over the limit produces `name exceeds maximum length (N > 19)`.
- [ ] **The policy's IDs are filled in.** `policy.yaml` on disk still has `SESSION_ID` and `ENVIRONMENT_ID` in its paths. `on-work.sh` replaces them using `sed` ahead of creation. Skip that step and the worker's heartbeat and every later call get a 403 with `"error":"policy_denied"`.
- [ ] **Scripted `exec` calls close stdin.** When stdin is not a terminal, `openshell sandbox exec` consumes all of it before sending its request. An inherited pipe that never closes hangs the call indefinitely, and `--timeout` does not fire. Append `</dev/null`, which `on-work.sh` does for its `pgrep` call. No other `openshell` subcommand reads stdin.
- [ ] **Network checks go through a session.** The policy's network rule names `/usr/local/bin/ant` and so extends only to `ant` and its child processes, the agent's shell among them. An `exec`-launched `curl` is not such a child and reports `curl: (7) Failed to connect`, even for a route the policy allows.